The Claude Code plugin layout assigns each component a location under the plugin root, the plugin's own directory. Most plugins start with these:

* `.claude-plugin/plugin.json`: the manifest, which names the plugin
* `skills/`: one `<name>/SKILL.md` directory per skill
* `commands/`: flat Markdown files, the older form of skills
* `agents/`: one Markdown file per subagent
* `hooks/hooks.json`: hook configuration
* `.mcp.json`: MCP server definitions

The full layout has additional locations beyond these six, and a plugin includes only the ones it uses.